The `max_tokens` stop reason, reported as `stop_reason: "max_tokens"`, can arrive from Claude Haiku 5.5 before a single word of text has been produced. Thinking counts toward the `max_tokens` limit of a Messages API request, so a small limit can be spent entirely on thinking. Two remedies exist. One is a larger `max_tokens`, with room for both thinking and the answer. The other is a lower effort level in `output_config.effort`, the setting that controls how much Claude Haiku 5.5 thinks. Requests that omit `thinking` are exposed too, since adaptive thinking is on by default.